**Worked example: a data visualization report in Modern Minimalist**

Suppose an analyst is preparing a short report of charts and wants to style it with Modern Minimalist, a theme from the theme-factory skill in Anthropic's anthropics/skills repository. The choice fits, since the theme's file names data visualization as one of its best uses, together with tech presentations, architecture portfolios, design showcases and modern business proposals.

The analyst starts with the colors, each of which has a stated role in the theme. Charcoal, `#36454f`, is the primary dark color, so it could fill the title band at the top of the page. White, `#ffffff`, is designated for text and clean backgrounds, which makes it the choice for the lettering on that dark band and for the open area behind each chart. Light Gray, `#d3d3d3`, covers backgrounds and dividers, and the analyst uses it for the lines between sections and for a shaded panel of notes. Slate Gray, `#708090`, is the medium gray for accents, and here it marks a highlighted figure beside a chart. These placements are the analyst's own reading of the roles, because the theme file assigns roles to colors without prescribing a layout.

Fonts come next. The report's title and section headings go in DejaVu Sans Bold, the theme's header font, and the explanatory paragraphs go in DejaVu Sans, its body font. At that point the report uses all four colors and both fonts that Modern Minimalist defines.